# Worked example: APEXLEAF and APEXSEED

The `infringement-triage` skill in the ip-legal plugin of Anthropic's claude-for-legal repository gives this sample invocation:

```
/ip-legal:infringement-triage "competitor launched a tool called APEXSEED in class 9 — we have APEXLEAF registered in class 9; likely confusion?"
```

The owner of APEXLEAF is the potentially senior party, the one whose right may have been taken. That makes this a "mine's being copied" triage, which routes toward an assertion letter. Had the maker of APEXSEED asked instead, the factors would be the same, because the skill treats them as symmetric, but a "we might be exposed" triage routes toward a risk memo.

Claude is told to walk the confusion factors and flag direction without concluding:

- **Similarity of marks:** the two names are compared by sight, sound, meaning and commercial impression.
- **Similarity of goods or services:** the test is expected source, not identity of the goods.
- **Channels of trade.**
- **Consumer sophistication.**
- **Strength of the senior mark:** APEXLEAF is placed as fanciful, arbitrary, suggestive, descriptive with secondary meaning, or generic.
- **Intent:** the relevant signs are evidence of copying, knock-off trade dress or a near-miss mark.
- **Actual confusion:** any evidence counts, such as surveys, misdirected inquiries or social media.
- **Likelihood of expansion, or bridging the gap:** the question is whether the zones overlap commercially.

Dilution is a separate analysis under the federal TDRA (15 U.S.C. § 1125(c)) and any applicable state statute. It requires that the senior mark be famous to the general consuming public, and fame within a niche falls short. The skill cites *Starbucks Corp. v. Wolfe's Borough Coffee, Inc.*, 588 F.3d 97 (2d Cir. 2009) as representative. Unless APEXLEAF is plainly famous nationally, Claude is to flag dilution as a stretch.